**"Providers" in Anthropic's Consumer Terms, as of the April 2024 update: who counts?**

Four groups were named. In the Consumer Terms of Service update that took effect April 15, 2024, Anthropic updated the definition of "Providers" to include its affiliates, its licensors, its distributors, and its service providers. The term matters because the same update clarified that these Providers are intended third-party beneficiaries of specified disclaimers and limitations of liability in the terms. Anthropic's Claude Help Center article gave this as a summary of the change, and it encouraged users to read the updated Terms of Service in full for the actual wording.